**Signaling a quick read rather than a finance model**

A request to compare budget scenarios could mean a detailed model for the finance team or a fast look at the overall shape. Someone who wants the fast look can make that clear to Claude in chat by describing the situation behind the request. A phrase like "board call in an hour" is enough to serve as this decision context.